**Warning before a sign-in runs out**

Marguerite runs a long-lived agent on an office computer that summarizes supplier emails. It uses her saved claude.ai login, and she keeps a calendar reminder to sign in again, based on a guess about when the login lapses.

The Claude Agent SDK for TypeScript can replace the guess. Version 0.3.318 added a `credential_expires_at` field to result messages. It tells when the stored claude.ai sign-in in use ends. The developer who looks after her agent can read the field from each result and show a reminder as that time gets close.

The field is optional, so the code must handle result messages that don't carry it. It describes the stored claude.ai sign-in that is in use, and it requires SDK version 0.3.318 or later.